**Moving a task into a project doesn't bring the folders**

Kofi, a museum curator, began drafting exhibit labels in a standalone task and later moved it into his exhibition's Cowork project. Claude can now use the style guide that he added to the project as a file, yet it can't open the photographs in the folder that he connected.

His museum deploys Claude Desktop with its own model provider, and in such organizations the two kinds of content are treated differently. A task moved into a project can use the files added to the project, but not the folders connected to it. If Kofi moves the task out again, it keeps that access to the added files.

For work on the photographs, he can select the project in the sidebar, which starts a new Cowork session with the project's folders mounted and its instructions applied.